**Code review flagged my `.amount("25")` on a Claude Managed Agents budget. I want a $25 limit, so what's wrong with it? (Rust SDK)**

The reviewer caught a units error. A Managed Agents budget counts in cents, so `"25"` means 25 cents, a hundredth of what you intended. For $25.00, the Anthropic Rust SDK needs the string `"2500"`:

```rust
use anthropic::types::beta::{BetaCurrency, BetaMonetaryAmount};

let cap = BetaMonetaryAmount::builder().amount("2500").currency(BetaCurrency::Usd).build();
```

By the same arithmetic, `"500"` is $5. Wrap `cap` with `BetaManagedAgentsBudget::limit(cap)` and hand it to `.budget(...)` on the `SessionCreateParams` that you send to the beta call `client.beta().sessions().create(params)`. The budget belongs in that creation call, because a session can't have one added after it exists.